**I've used ChatGPT for a long time and it knows my preferences. If I try Claude, do I have to start from zero? Someone mentioned a plugin called Configure might help.**

Configure Memory, a plugin in the Claude marketplace, is aimed at that situation. According to its listing, Configure lets you bring your memories and preferences over from ChatGPT and other assistants, so that Claude knows how you like to work from your first conversation. That outcome is the listing's own claim. Configure is a single memory that goes with you between AI assistants, and the memories from ChatGPT or another assistant come into it when you set up your account on configure.dev, not through Claude itself.